**When a repo map falls short**

API documentation, business rules and logic, and descriptions of how key workflows run are examples of material that teams with legacy apps or monorepos should keep current and within Claude's reach. A wiki is one suitable place. The reason is that a map of the repository drafted by Claude may not be enough for these codebases, so technical and non-technical documents are kept alongside it. The warning and the advice both appear in "The path to an AI-native SDLC," an Anthropic article from December 17, 2026.